Developers at a robotics startup clone many outside repositories, and some arrive with files that add their own tool servers to Claude Code. The engineering manager has been asking people to delete those files by hand. The team uses Claude Desktop on 3P, the third-party deployment.

The managed-configuration key `strictPluginOnlyCustomization`, an enum array available since version 19.56994.0, replaces that chore:

```json
{"strictPluginOnlyCustomization": ["mcp"]}
```

Claude Code then connects no MCP server from a repository's `.mcp.json` or sub-agent files, or from a user's Claude Code files. Plugins' servers still run, and servers that users add in the Claude Desktop app still connect.

The key also accepts `skills`, `agents` and `hooks`, but only `["mcp"]` has an effect. Where Claude Code managed settings exist, they usually win without `parentSettingsBehavior: merge`.